# Briefing: You.com as an Anthropic customer

**Who they are.** You.com is presented in Anthropic's customer story as a "productivity engine." Millions of knowledge workers and businesses use it for research, for complex problems and for workflows automated by AI agents. The platform is built on large language models (LLMs), and Claude is one of them.

**Why Claude.** You.com chose Claude as a key AI model for three qualities it saw: advanced reasoning, the ability to handle complex tasks, and a natural tone. The company judged Claude a good fit for productivity applications and for deep research scenarios in which large amounts of information must be analyzed. The story does not name a specific Claude model version.

**Where Claude is used.** Four uses are listed:

- generating in-depth research reports by analyzing multiple sources
- automating complex workflows for enterprise customers
- providing coding assistance and analyzing data visualizations
- offering customizable AI agents that users can configure for specific tasks

**Reported results.** For the year leading up to the story, Anthropic reported that You.com's revenue increased 1000% and that the platform hit 1 billion lifetime queries. Users reported a 15% increase in productivity, or nearly 1 day of work saved per week.

**What drove growth.** The story said that giving users all-in-one access to the latest and most powerful LLMs, Claude among them, helped fuel You.com's growth, and it described revenue as up 1000% "since January."